**What to check before pulling Drive documents into Claude**

If documents stored in Google Drive cannot be added to a Claude project, three requirements are worth reviewing. Is the project private? Drive files can be added only in private projects. Has Drive been connected to Claude? The connection has to exist beforehand. And on a Team or Enterprise plan, has an Owner enabled it? With these met, the Google Drive option in the knowledge base's add menu brings the files into the project's reference material.